**Real integrations for `search_knowledge_base`, `lookup_customer` and `get_ticket`**

These three mock tools in the Claude Agent SDK workshop (`anthropics/agent-sdk-workshop`, Python) read static JSON and are among those suggested for swapping to a real API first. `search_knowledge_base` can be connected to the Notion API, the Confluence API or an internal wiki search. `lookup_customer` pairs with Salesforce, HubSpot or your own CRM. `get_ticket` can be backed by Zendesk, Linear or Jira.